**Arguments of `sessions.resources.update` (Claude Managed Agents, Ruby SDK)**

`client.beta.sessions.resources.update` changes the GitHub token of a repository that a Claude Managed Agents session has already mounted. Its first argument is positional and is the ID of the repository resource, not the ID of the session. The session is identified by the keyword `session_id:`, and the replacement token is given as `authorization_token:`. In the Ruby call below, `repo_resource_id` holds the mounted repository's resource ID.

```ruby
client.beta.sessions.resources.update(
  repo_resource_id,
  session_id: session.id,
  authorization_token: "ghp_your_new_github_token"
)
```